Knowing where to look in the bucket saves time while you confirm an Enterprise Frontier Safeguards (EFS) setup. With this beta feature on Claude Models on Google Cloud (Anthropic managed), the objects to find are new Sealed Safety Data from the workspace that uses your bucket, and the first one starts a 10-minute period of test requests only. That signal isn't valid when a different workspace already sends data to the bucket. Open the folder for your organization in the bucket, and check for fresh objects under `safeguards-data/slab/`.